**Worked example: pairing Claude Tag across a Slack Enterprise Grid**

Priya wants Claude Tag, which is Claude working in Slack channels, for a company on a Claude Enterprise plan. The company's Slack is on Enterprise Grid, and Marco is a Slack Org Admin.

**Getting the role.** Priya is an Owner of another Claude organization, but roles are per organization, so that status doesn't count here. Only an Owner can pair a workspace or turn Claude Tag on. An existing Owner promotes her at `claude.ai/admin-settings/members`. That Owner could also have run setup personally.

**Installing the app.** Priya writes to Marco early, because app approval can take time and most workspaces restrict installation to admins. The app is listed in the Slack Marketplace at claude.com/claude-for-slack, where installing means clicking **Add to Slack** and approving the permissions. On Enterprise Grid the install takes two Slack actions, which Marco completes.

**Scheduling.** A pairing code can be used once and lasts 15 minutes from when it's issued, so the two pick a time when both are online.

**Choosing the code.** Marco invites Claude to a channel with `/invite @Claude` and sends `@Claude connect`. Because he is an Org Admin (an Org Owner would see the same), the reply holds two codes:

| Prefix | What it pairs |
| :- | :- |
| `workspace_` | Only the workspace where the command was sent |
| `enterprise_` | The whole Grid |

He sends Priya the `enterprise_` code, which is the one to paste.

**Redeeming.** Priya opens `claude.ai/admin-settings/claude-tag`, puts the code in **Paste the pairing code**, waits for the **Connected to** confirmation, and clicks **Pair workspace**. Claude usage in a connected workspace is billed to the Claude organization that redeemed the code, which is Priya's.